# Notes for Windows users of Claude Code 2.1.335

Claude Code version 2.1.335 shipped on December 3, 2026 with two Windows-specific changes worth learning, plus a VS Code setting that is not tied to Windows.

The first change concerns the keyboard in the VS Code extension. Windows takes Ctrl+Esc and Ctrl+Shift+Esc for itself, so the extension's shortcuts were reassigned. Alt+Y became the way to focus Claude, and Shift+Alt+Y became the way to open a new tab. Anyone writing onboarding notes for Windows developers should list these two combinations.

The second is a managed setting named `disableWindowsBashCommandSplit`. It is meant for tools that match command lines. Setting it to `true` on a Pro or Max plan keeps Bash commands in one argument. The cost is that long commands may fail. The setting carries a version condition of v2.1.319 or later, which `claude --version` can confirm. If no tool on the machine matches command lines, the stated reason for turning it on is absent, while the risk to long commands remains.

The VS Code setting is `claudeCode.openSessionsInActiveGroup`. The release added it for people who pick sessions from the session list and want each one opened in the editor group that is already active. Without it, the session opens in a new group.